Is hand-building an HTTP header necessary? A Python developer on a wedding-planning product wants each planning agency's Claude requests labeled as that agency's, and assumes so.

It isn't. Claude API user profiles give each end customer a `uprof_` ID, and the Anthropic Python SDK accepts it as `user_profile_id` on `client.messages.create(...)`. The SDK turns it into the `anthropic-user-profile-id` header:

```python
client = anthropic.Anthropic()

message = client.messages.create(
    model="claude-opus-5-6",
    max_tokens=1024,
    messages=[{"role": "user", "content": "Draft a day-of timeline."}],
    user_profile_id=profile_id,
)

print(message)
```

Here `profile_id` comes from the server's own record of the signed-in agency. The same option is spelled differently elsewhere: `.userProfileId()` in Java, `userProfileID` in PHP, `UserProfileID` in both Go and C#, and `--user-profile-id` in the `ant` CLI. Each of these adds the header for you.